**Which parts of a plugin work in a Claude Desktop on 3P chat**

Only some of what a plugin contains is active in Chat in Claude Desktop on third-party (3P). Sub-agents never run there. Hooks behave as in tasks once the app is at 1.52386.0 or later. Skills, whether from organization plugins, plugin marketplaces, user-added plugins or written by the user, work from 1.44121.4 and can be called as slash commands. If a skill executes scripts, Chat also needs sandboxed code execution, which comes from turning on advanced file analysis.